**Checking `iss` after URL decoding**

`iss` is the callback parameter that names the issuer of a sign-in in Sign in with Claude, a Beta Service. In the raw redirect it appears encoded, as `iss=https%3A%2F%2Fidentity.anthropic.com%2Fusers`. Once decoded, it must be exactly `https://identity.anthropic.com/users`. In Python, with `params` holding the callback's decoded query parameters:

```python
if params.get("iss") != "https://identity.anthropic.com/users":
    raise ValueError("iss does not match")  # redirect to your error page
```

The redirect itself comes from `auth.claude.com`, but that host isn't the value to compare against.